A Claude Security GitHub Action scan runs in a sandbox that has no network, no `sudo` and no access to the job's token. The scan can spend the model credential, although it does not hold that credential. The sandbox does not close every route for data: what the scan reads can leave by a model request or by the review.